At least 10x quicker than before is how fast, by Anthropic's account, one company's users can spin up infrastructure now that Claude Managed Agents is its default integration. The company's service takes customers from a prompt to a deployed app. Anthropic cited it among the teams building on Managed Agents at the April 8, 2026 launch, and its name is Vibecode.